Unclaimed messaging angles, exploitable positioning gaps, underserved audience segments and content or channel openings show a company where it can gain on its rivals. The risks run the other way: competitor strengths in areas where the company is vulnerable, trends favoring rival positioning, and recent moves that could shift the market. The `/competitive-brief` skill in the marketing plugin of Anthropic's knowledge-work-plugins repository gathers the first four items under Opportunities and the last three under Threats.